# When a well-formed request meets the wrong model

Several 400 `invalid_request_error` responses from the Claude API arise because a value that works on one model is refused by another. Thinking types and tool versions both show the pattern.

**Thinking types.** Extended thinking is requested with `thinking: {"type": "enabled", "budget_tokens": N}`, and adaptive thinking with `thinking: {"type": "adaptive"}`. Claude 4.5 and earlier models, which support only extended thinking, respond to the adaptive type with `adaptive thinking is not supported on this model`. The remedy there is the `enabled` form with a budget. Claude 4.7 and later models sit on the opposite side. They have no extended thinking, and `enabled` produces this message:

```text
"thinking.type.enabled" is not supported for this model. Use "thinking.type.adaptive" and "output_config.effort" to control thinking behavior.
```

On those models the request moves to adaptive thinking.

**Tool versions.** Each model accepts particular versions of the computer use tool, and sending a version's beta header does not make an unaccepted version work. Claude Opus 5.5 on the Claude API rejects one such version with a message that opens:

```text
'claude-opus-5-5' does not support tool types: computer_20251124.
```

Two repairs exist. Where the model supports the computer use toolset, `computer_toolset_20260801` takes the place of `computer_20251124` or `computer_20250124`, and the other migration changes follow. Alternatively, the request can use the earlier tool version listed for that model and platform, if one exists.

The same message covers every Anthropic-defined tool type that a model doesn't support, so it can appear in applications that never use computer use. Its `Did you mean one of` portion names the types that the model accepts.